Messages already saved from a newest-first transcript read are not wasted when the Claude Compliance API reports that a page is too large. Each message has the same `id` in either direction, so the client rereads the local session (one that runs on a user's machine) oldest first and deduplicates on `id`. The reread calls `GET /v1/compliance/apps/sessions/local/{session_id}/messages` without `page` and without `order`, or with `order=asc`, then passes along `next_page` until it comes back `null`. This recovery, never a retry, is the response to `transcript_page_read_limit_exceeded` on an `order=desc` request.